# Four wrong guesses about action names on Claude Platform on AWS

An IAM wildcard such as `aws-external-anthropic:Delete*` matches action names, so on Claude Platform on AWS the name assigned to a route decides whether a deny applies. The guesses below are all natural and all mistaken.

**"An HTTP `DELETE` means a `Delete` action."** Removing a skill version with `DELETE /v1/skills/{id}/versions/{version}` is `UpdateSkill`, and removing a session resource is `UpdateSession`. Both requests survive a deny on `Delete*`.

**"Agents are removed by a delete action."** Agents have no hard delete. The available operation is archiving, authorized by `ArchiveAgent` on `POST /v1/agents/{id}/archive`, and `Delete*` does not match that name either. Closing off all writes under `/v1/agents` means denying `ArchiveAgent`, `CreateAgent` (`POST /v1/agents`) and `UpdateAgent` (`POST /v1/agents/{id}`).

**"Publishing a new skill version is `CreateSkill`."** That action authorizes `POST /v1/skills` alone, just as `DeleteSkill` authorizes `DELETE /v1/skills/{id}` alone. A new version goes through `UpdateSkill`, so a deny on `Create*` lets it pass. The complete write block for `/v1/skills` names `CreateSkill`, `UpdateSkill` and `DeleteSkill`.

**"`ArchiveSession` archives anything inside a session."** Its single route is `POST /v1/sessions/{id}/archive`, which applies to the session as a whole. Archiving one thread of a session requires `UpdateSession`. Other session actions do read as expected: `CreateSession` is `POST /v1/sessions`, `ListSessions` is `GET /v1/sessions`, and `DeleteSession` is `DELETE /v1/sessions/{id}`.